To compare the report's own forecasts with consensus, an earnings preview lines up Revenue, Diluted EPS, Gross Margin and Operating Income in rows, then adds 2-3 KPIs particular to the company, such as comp sales, eComm growth or membership revenue. Each metric shows a Consensus value, an Our Estimate value and a y/y (year-over-year) Change, which for Gross Margin is in basis points. Kensho and S&P Capital IQ are the credited data sources. This is the page 2 consensus estimates table in the report template of S&P Global's earnings-preview-beta skill.